A continuous improvement analyst wants one figure for how fast her plant starts looking for a new vendor after bad purchased parts reach a customer. She can't decide which team should be responsible for it.

The `supplier-escape-to-alternate-source` skill in the Claude for Manufacturing plugin names a headline metric for its chain: time from escape to alternate-source RFQ (request for quotation) issued. An escape here means that containment has placed parts at or past a customer. The skill says that the metric cannot be owned by one skill, because root cause analysis sits in the middle of the window and can take days or weeks. The chain therefore measures it in two segments, split at the point where the supplier-caused flag is raised. Two segments need three timestamps, and `ncr-writeup`, `root-cause-capa` and `supplier-quote-request` each write one.